An IT helpdesk agent should gain a password-reset tool only after a ticket is classified as a login problem.

Mid-conversation tool changes, which alter the tool set partway through a conversation, cover this. They are in beta on the Claude API, Claude Platform on AWS, Vertex AI, Microsoft Foundry and Amazon Bedrock, though not through Bedrock's InvokeModel API, per the docs. Supported models match mid-conversation system messages: Claude Opus 5, 5.6, 5.5 and 4.8, Fable 5, 5.1 and 5.2, Mythos 5, 5.1 and 5.2, Sonnet 5.6 and 5.5, and Haiku 5.5, but not Sonnet 5. Bedrock support on Fable 5.2 and Mythos 5.2 should not be counted on.

Two betas exist. `mid-conversation-tool-changes-2026-07-01` makes changes by reference. `inline-tools-2026-09-15` allows changes by value or by reference, on the Claude API, Claude Platform on AWS, Claude Models on Google Cloud (Anthropic managed) and Microsoft Foundry.